Tool search is a pattern Anthropic recommends for making Model Context Protocol (MCP) clients context-efficient. It defers loading tool definitions into context, so the agent searches the catalog at runtime and pulls in relevant tools when needed. In Anthropic's testing, tool search tended to cut tool-definition tokens by 85%+ while maintaining high selection accuracy. It is a form of progressive disclosure and belongs on the client side, since in MCP the server securely exposes capabilities while the client orchestrates them and manages context.